**Q: I've been telling my team that the Bloomberg Law plugin for Claude has just one search-related tool. True?**

Not quite, because there are two. The Bloomberg Law plugin in the Claude marketplace includes `BLAW__docket_search` and also `BLAW__docket_visualize_search_results`, whose name refers to visualizing the results of a search. Both are among the plugin's 17 listed tools. The plugin connects Claude to Bloomberg Law MCP for access to federal and state court dockets, the records that courts keep of their cases, and it lets users search across cases, parties, courts, judges, filings, and keywords.